**Tracking background work started by an agent**

The agent in a Managed Agents session (Claude API, beta) can start work that proceeds in the background, and a client can tell from the event stream where that work begins and finishes. Each piece of such work is called a workflow run, reported by `workflow_run.*` events. Exactly one event precedes all the others for a run: `BetaManagedAgentsWorkflowRunCreatedEvent`. Exactly one follows all the others, after which the run emits no more of them: `workflow_run.status_ended`.